**"Expiring next" on the Billing page**

"Expiring next" is shown under the balance on the Claude for government Billing page when credits in the billing account expire within 30 days. The billing account is the funding pool that the organization spends from. The line gives the amount that expires next and the last day on which it can be used, with the day stated in UTC. An example is "$5,000.00 expires on Mar 31, 2027".